**Incremental responses, base64 bodies, timeouts and redirects in mods**

A Claude Code mod, meaning extension code in a plugin, that wants a response body while it is still arriving calls `$.http.stream`. Other needs are met by `$.http.fetch`: a base64 request body is written `{ base64 }`, a timeout of at most ten minutes goes in `timeoutMs`, and manual redirect handling is `redirect: "manual"`. Version 2.1.333, released November 30, 2026, introduced each of these.